**Calling Delete Spend Limit with curl**

Delete Spend Limit, a beta organization endpoint of the Claude API, can be called with curl by putting the spend limit's ID at the end of the URL and setting the method with `-X DELETE`. The request below sends the optional `anthropic-version` header and passes the API key as a Bearer token in the `Authorization` header.

```bash
curl https://api.anthropic.com/v1/organizations/spend_limits/$SPEND_LIMIT_ID \
    -X DELETE \
    -H 'anthropic-version: 2026-10-21' \
    -H "Authorization: Bearer $ANTHROPIC_API_KEY"
```